**The immediate pitfall of AI use in creative practice**

The immediate pitfall, according to Claude Academy's AI Fluency for Creative Work course, is reaching for AI when you do not know what you want. The course contrasts it with convergence and skill atrophy, which it classes as long-term pitfalls. All three are covered in the Delegation and Diligence lesson, which also builds the habit of knowing when to step back and not delegate.